**`provider_config` for an AWS external key**

`provider_config` is a nested object on the external key shown in the example response of the Claude API's beta List External Keys endpoint. For the AWS key in that example, it holds `type` set to `aws`, a `kms_arn` with the ARN of an AWS KMS key, a `region`, and a `role_arn` with the ARN of an IAM role.

```json
"provider_config": {
  "kms_arn": "arn:aws:kms:us-east-1:111122223333:key/abcd1234-5678-90ab-cdef-000011112222",
  "type": "aws",
  "region": "us-east-1",
  "role_arn": "arn:aws:iam::111122223333:role/anthropic-cmek"
}
```